**Claude Platform on AWS is still AWS, so the Opus 4.8 model string needs the `anthropic.` prefix there, right?**

It doesn't. Claude Platform on AWS identifies Claude Opus 4.8 with the plain ID, `claude-opus-4-8`. Only the two Amazon Bedrock platforms add a prefix, and they use different ones:

```
Claude Platform on AWS             claude-opus-4-8
Amazon Bedrock                     anthropic.claude-opus-4-8
Amazon Bedrock (bedrock-runtime)   global.anthropic.claude-opus-4-8
```

The unprefixed `claude-opus-4-8` is also the ID on the Claude API, on Microsoft Foundry, and on Claude Models on Google Cloud, in both the Google managed and the Anthropic managed versions. If your configuration picks the model ID by cloud vendor, change it to pick by platform, because AWS alone has three different strings for Claude Opus 4.8.